Claude in Amazon Bedrock and Claude on Amazon Bedrock differ by one word in the name, and they refer to different endpoints. The "in" version is the Messages API, served at `/anthropic/v1/messages` on `bedrock-mantle`. The "on" version covers the `InvokeModel` and `Converse` APIs, which are served on `bedrock-runtime`. Both endpoints belong to Amazon Bedrock, so check which one a piece of code targets.